**NCMEC report identifier in a law enforcement request to Anthropic**

The NCMEC report identifier is the reference that identifies an NCMEC report connected to a matter. Anthropic asks for it in a law enforcement request for records, if applicable. The item is conditional: a law enforcement agent authorized to gather evidence in connection with an official investigation should include the identifier in the email to Anthropic when one applies to the matter at hand.